**Signed in, but Claude Desktop shows no models**

*Q: User signs in fine to Claude for Government, but Claude Desktop offers no models. Why?*

Check the member's seat tier, the setting that decides which models they can use and how much. A member whose tier is Unassigned can sign in, but Claude Desktop offers them no models.

An organization owner fixes it in the admin view of the web portal: open Users and choose a tier from that member's Seat tier dropdown. The change applies at once, and the models appear the next time the member starts Claude Desktop. If directory groups set tiers in your organization through directory sync (SCIM), change the group in your identity provider, since a hand-set tier can be overwritten while sync is connected.